Archived Claude Managed Agents deployments are left out of a `find_one_by` lookup by default. Filtering by status is not the way to include them: `status` takes only `active` or `paused` (leaving it out matches both), and it may not be used together with the archive filter. The lookup instead sets `include_archived` to true, with no `status`, in the `anthropic_beta_deployment` data source of the public beta Anthropic Terraform provider.

```hcl
data "anthropic_beta_deployment" "any" {
  find_one_by = {
    agent_id         = var.agent_id
    include_archived = true
  }
}
```